**Filling a seat that excludes authors in Claude Approvals**

Some Claude Approvals rules have a seat that the pull request's authors can't fill. When the pull request comes from a fork or an outside contributor, look for a person with write access, a maintainer, who isn't a known author of it. That person's approval can fill the seat. To see whether this applies, open the repository's policy file, `.claude/approvals.yml`, which sets who has to approve, and look for a rule that contains `"!pr/authors"`.